**An office manager who can add people but can't open the billing page**

Rosa runs the office at a landscape architecture firm that uses Claude on a Team plan. She was given the Admin role so that she could onboard new hires, and adding them works fine. When the bookkeeper asks her to look something up on the billing page, she finds that she has no access to it.

Nothing is broken. On Claude Team and Enterprise plans, these two areas have different permission levels. Organization Admins can manage members in Organization settings > Members. Organization settings > Billing is open only to Owners and Primary Owners.

Rosa can keep handling the member list herself, but the bookkeeper's question has to go to someone at the firm who holds the Owner or Primary Owner role.